A weather-app developer wants his agent's container to call two services, his forecast feed and his map tile server. His stopgap has been a sentence in the prompt asking the agent to stay on those sites.

The Claude API (beta) handles this in the environment's configuration. For a `cloud` environment whose `networking` type is `limited`, the `allowed_hosts` field is an array of strings naming the domains the container can reach. He sends it in the body of `POST /v1/environments`:

```json
{
  "name": "forecast-agent",
  "config": {
    "type": "cloud",
    "networking": {
      "type": "limited",
      "allowed_hosts": ["forecast.example.com", "tiles.example.com"]
    }
  }
}
```

The field belongs to the `limited` policy only; the `unrestricted` policy has just its `type`. Two separate flags, `allow_mcp_servers` and `allow_package_managers`, can permit access beyond this list.